A theater's script-feedback tool shares a Node.js process with the ticketing code. The developer has built a separate collector for the feedback tool's timing records and wants to hand it straight to the one Claude client that the tool uses.

The Anthropic TypeScript client takes its tracing settings through the `openTelemetry` constructor option. Its `tracerProvider` field accepts a specific OpenTelemetry tracer provider, the object that creates spans (timed records of operations). The content mode is set in the same option, nested under `traces` as `contentMode`.

```typescript
import Anthropic from "@anthropic-ai/sdk";

const client = new Anthropic({
  openTelemetry: { tracerProvider: provider, traces: { contentMode: "content" } },
});
```

Here `provider` is the tool's own `TracerProvider`, built from `@opentelemetry/sdk-trace`. The nesting matters when typing this out: `tracerProvider` sits directly under `openTelemetry`, while `contentMode` sits one level deeper, inside `traces`.